**Q: New to Claude Code. I have a few personal preferences I want in all my projects. Do I have to copy rule files into every repo?**

No copying is needed. Put them in `~/.claude/rules/`. These user-level rules apply to every project on your machine, which makes them the place for preferences you want everywhere:

```text
~/.claude/rules/
├── preferences.md    # Your personal coding preferences
└── workflows.md      # Your preferred workflows
```

The folder also suits shared rules. Symlinking rules into a project's `.claude/rules/` from outside the working directory requires you to approve external imports for that project, whereas rules kept in `~/.claude/rules/` load without that approval. If you set `CLAUDE_CONFIG_DIR`, use `$CLAUDE_CONFIG_DIR/rules/` instead.